An auction house uses Claude to draft catalog descriptions, and its operations lead will sign off on one total for improving them against a test set. The developer plans five rounds and is about to quote five times the price of a run.

That quote omits two things. The budget for an eval hill-climb is `(N + 1) × R × $X`. N is the number of planned rounds, and the added 1 is the baseline. R counts reps, the repeat runs of each case, and $X is the cost of one pass at one rep. With N = 5, R = 3 and $8 a pass, the total is $144. The N, R and case count presented must match what is run. If a fourth rep ($192 in all) or the data split later pushes spending above the approved ceiling, the developer says so before proceeding.